**Q: I've run plenty of intercompany recons, but this is my first in Claude Cowork. Which connectors matter, and what does each one do?**

Three connectors apply, all set up under Customize → Connectors in Claude Cowork:

- **NetSuite** pulls GL detail and intercompany subledgers directly from the system of record.
- **Microsoft 365** builds the recon workbook in Excel with working formulas, tie-outs, and a tab for journal entry (JE) upload.
- **Google Drive** is optional. It reads the FX rate sheet and the prior-period recon from the shared close folder.

NetSuite covers the ledger data, Microsoft 365 covers the deliverable, and Google Drive covers reference files kept in a shared folder. You control the permissions and access for your connected tools.